**Reference card: JSON Schema vocabulary for Claude structured outputs**

Only part of JSON Schema is available to structured outputs, the Claude API feature that keeps a response (`output_config.format`) or a tool input (`strict: true`) within a schema.

| Need | Supported | Not supported |
|---|---|---|
| Types | object, array, string, integer, number, boolean, null | |
| Fixed values | `enum`, `const` | |
| Composition and reuse | `anyOf`, `allOf`, `$ref`/`$defs` | recursive schemas |
| Strings | the ten formats below | `minLength`, `maxLength` |
| Numbers | | `minimum`, `maximum`, `multipleOf` |
| Arrays | | complex array constraints |
| Extra keys | `additionalProperties: false`, required on all objects | any other value |

The ten string formats fall into three groups:

- Time: `date-time`, `date`, `time`, `duration`
- Network: `hostname`, `uri`, `ipv4`, `ipv6`
- Identifiers: `email`, `uuid`

A server inventory record built only from the supported column looks like this:

```json
{
  "type": "object",
  "properties": {
    "host": {"type": "string", "format": "hostname"},
    "address": {"anyOf": [
      {"type": "string", "format": "ipv4"},
      {"type": "string", "format": "ipv6"}
    ]},
    "role": {"type": "string", "enum": ["web", "db"]},
    "cores": {"type": "integer"}
  },
  "required": ["host", "address", "role", "cores"],
  "additionalProperties": false
}
```

Suppose `cores` must stay under a ceiling. What happens to that rule depends on how the schema is written. In a Pydantic model (Python SDK) or a Zod schema (TypeScript SDK), the SDK takes the unsupported constraint out before sending and enforces it on the client. A raw schema placed in `output_config` reaches the API exactly as written, so `maximum` belongs in application code in that case.